**`claude_ai_` and `plugin_` prefixes in MCP skill names**

`claude_ai_Docs:pdf` and `plugin_my-plugin_docs:pdf` show the prefixes that connector and plugin servers add to MCP skill names in Claude Code, where the base pattern is `<server>:<skill>`. The first is the terminal name of a `pdf` skill from a connector named Docs. The second is a `pdf` skill from a `docs` server that comes from `my-plugin`. Within the `<server>` part, spaces and punctuation other than `-` become `_`. MCP skills need Claude Code v2.1.331 or later, and connector skills need v2.1.347 or later.